`modernize-uplift` is the command in the code-modernization plugin for Claude Code that handles same-stack version moves, meaning a move between two versions of the same technology. It works in four steps: it catalogs what changes between the two versions, records a measured baseline, migrates one pilot unit, and then migrates the rest by playbook. The plugin's changelog lists it under release 1.0.0.